**Handoff note: the Slack channel provisioner**

To whoever maintains this job next: it calls the Claude Tag API (beta, Claude Enterprise only) through the Python SDK to configure Claude Tag, which is Claude replying in Slack threads when mentioned. The core call is this:

```python
channel = client.beta.organization.claude_tag.slack_channels.create(
    slack={"workspace_id": "T01ABCD2EFG", "channel_id": "C05HJKL6MNP"},
    settings={"instructions": "Link the ticket number in each answer."},
)
print(channel.id)
```

**Where the inputs come from.** List the connected workspaces first and copy `slack.workspace_id`. The channel ID is in the channel's details in Slack.

**Reruns change stored values.** For a channel that is already set up, this request replaces each setting it sends and keeps the rest. A rerun puts the ticket-number text back in place of any instructions stored on the channel since. Send only the settings you intend to write.

**Keep channel instructions specific.** Settings exist in the organization's Slack defaults in claude.ai, in each workspace, and in each channel, and every setting inherits by its own rule. A channel's instructions add to its workspace's, so there is no need to repeat the workspace text here. The on/off setting behaves differently: a channel can turn Claude on while its workspace keeps Claude off.

**The response is partial.** The returned `settings` shows only values the channel stores. On a newly set up channel this call leaves `enabled` as `null`, meaning that the channel inherits whether Claude is on. Read what applies in the channel to confirm.

**What the job doesn't do.** Setup gives the channel an API ID and saves its settings, but it never adds Claude to the channel in Slack.